An identifier, a name, a description, a creation time and a last-updated time are what the Claude API reports about a single organization role. In JSON these appear as `id`, `name`, `description`, `created_at` and `updated_at`, five fields in all. Code that needs any of those values for a known role can get them from the Get Compliance Role endpoint, `GET /v1/compliance/organizations/{org_uuid}/roles/{role_id}`.